**Once I've got a 10-K in `edgartools`, how do I jump straight to risk factors or MD&A without scrolling the whole document?**

Call `filing.obj()`, which returns a rich object for a 10-K or 10-Q with its sections and financials, then index it by item number:

```python
tenk = filing.obj()

business = tenk["Item 1"]
risk_factors = tenk["Item 1A"]
mda = tenk["Item 7"]

text = filing.text()
```

Item 1 is the business section, Item 1A is Risk Factors, and Item 7 is Management's Discussion & Analysis. Those are 10-K item numbers; a 10-Q uses Part/Item naming. When you need to search, `filing.text()` returns the plain text of the entire filing. Sections run long, so the `edgartools-sec-data` skill in Anthropic's Research Desk workshop tells the agent to extract what it needs rather than paste whole sections into a reply.